**How do I let a few of our own staff read transcripts and review cases in the Enterprise Frontier Safeguards bucket? Is `s3:GetObject` on the whole bucket fine?**

Keep it narrower. The KMS key on an Enterprise Frontier Safeguards (EFS) bucket also encrypts retained data, so give these users no S3 grant on any other folder. In their own IAM policies, allow:

- `s3:GetObject` under `transcripts/`, `review-cases/`, `review-responses/`, `review-summaries/` and `review-notices/`.
- `s3:ListBucket`, restricted to those folders through an `s3:prefix` condition.
- `kms:Decrypt` on the bucket's key.

People who need a file's earlier versions also require `s3:GetObjectVersion` and `s3:ListBucketVersions`, under the same folder limits. Nothing that the Terraform setup file created has to change for any of this.